**Which beta header does computer use need on Claude Opus 4.6?**

*Setting up computer use with Opus 4.6. Do I need a special header?*

Yes, send `computer-use-2025-11-24`. A beta header gives access to experimental features before they join the standard API. This one is required for the computer use tool (screenshot, mouse, and keyboard control) with Claude Opus 4.7, Claude Opus 4.6, Claude Sonnet 4.6, and Claude Opus 4.5.

These four models support computer use only through the `computer_20251124` tool version, and the header must go on every request. In the Python or TypeScript SDK, pass the value through `betas` and use the beta namespace. Bash or text editor tools in the same request don't need the header.